**Two Google Cloud connections listing the same host**

If a bundle in Claude Tag already holds a Google Cloud connection with, for example, `storage.googleapis.com` under **Allowed hosts**, a new Google Cloud identity added there with the same host would never be used for it. You have two ways out: pick a different bundle, or remove the overlapping host. Claude Tag flags the overlap during connection with a message saying that a connection "already covers" the host "in this bundle".